A developer at a travel agency built two in-house tools for an agent, and both return links to hotel pages. She wants to know whether the agent may open those links, but the setting she reads back has no value at all.

She is reading agents through `anthropic_beta_agents`, a data source of the Anthropic Terraform provider (public beta). The attribute in question is:

```
items.tools.agent_toolset_20260401.configs.web_fetch.url_sources.client_tool_results
```

This read-only attribute says which custom tools' results contribute URLs that the `web_fetch` tool may fetch. It is null when it has not been set, and that null is permissive: every custom tool's results are allowed to contribute URLs. For her agent, a null `client_tool_results` therefore means that links from both in-house tools are eligible for fetching.